**One team's workspace on Claude Platform on AWS is experimental. How do I give only that workspace a monthly budget?**

Sign in to the Claude Console with the Admin role and open `platform.claude.com/spending/spend-limits`. Make sure there is at least one email recipient, because a limit requires one. An address in **Email recipients** under **Organization limit** satisfies both organization and workspace limits, while one under **Workspace limits** is sufficient for your case.

Under **Workspace limits**, pick the workspace from the dropdown menu and click **Set limit** or **Adjust limit** beside **Monthly spend limit**. An organization-wide limit uses the same buttons under **Organization limit**. Amounts are US dollars at list prices and sit below your usage tier's monthly spend cap.